Claude Code on a user's machine is returned by the Compliance API's local session endpoints, with stable coverage for Claude Enterprise organizations. Its `product_surface` value, the product identifier in responses, is `claude_code` whether it runs in the terminal, in Claude Desktop, or in an IDE extension. The session endpoints do not return Claude Code sessions authenticated with a Claude Console Developer API key. They also omit those run through a third-party cloud platform such as Amazon Bedrock, Claude Models on Google Cloud (Google managed), or Microsoft Foundry.